**Fields that accept a secret reference**

A secret reference (`secret:<id>`) keeps a credential's value on Claude Code's self-hosted Agent Proxy, and it works only in these fields:

- a bearer header value
- a basic password
- an OAuth 2.0 client credentials client secret or private key
- an OAuth 2.0 JWT bearer private key
- an AWS SigV4 secret access key
- a Google Cloud service account key, and any additional header values saved with it

When you save the credential, Anthropic refuses a reference in any other field, along with other kinds of reference such as `file:<path>`.